Instructors at a ski school have hundreds of technique clips, slope photos and a long training handbook. To make the clips searchable for a Claude coaching assistant, someone has been typing a caption for each one. The handbook has a different problem: sometimes the assistant needs one passage, sometimes a whole chapter file.

Both needs map to embedding models, which turn content into numerical vectors for comparing meaning. Anthropic offers none of its own, and Voyage AI by MongoDB is one provider with multimodal and contextualized models in its range.

For the clips and photos, the model is `voyage-multimodal-3.5`, which covers text, images and video. For the handbook, the model is `voyage-context-4`, recommended for chunk-level retrieval (a chunk being a piece of a longer text) and document-level retrieval. Access to Voyage AI models starts with a model API key created in MongoDB Atlas, stored as `VOYAGE_API_KEY`.